Three pieces make up the address of a server behind an MCP tunnel (Claude Platform, research preview): a subdomain from your proxy's `routes` map, the domain assigned to the tunnel, and the path that the server expects. With `wiki`, `abcd1234.tunnel.anthropic.com`, and `mcp`, the result is `https://wiki.abcd1234.tunnel.anthropic.com/mcp`. When creating a Claude Managed Agents session in the Claude Console, you type only the first and last pieces, into **Subdomain** and **Path**, and confirm the assembled URL on the **Resolves to** line.